**Questions and answers on the math reference for k12-check-for-understanding**

*What is this file?*
It is `references/math.md`, the instruction set Claude is given for building a math check in the `k12-check-for-understanding` skill. The skill belongs to Anthropic's k12-teacher-skills GitHub repository and produces a formative check of 1–3 items. Among other things, the file defines the content of the meta block, the labelled rows that describe a check.

*Which values can the `Rigor` row take?*
There are four: Conceptual, Procedural, Application and Mixed. The file says the label drives item format, representation and what a good distractor (a wrong answer choice) looks like.

*What does the `Grade` row report?*
It gives the grade the items are written for.

*How long is the `Learning goal` row, and what goes in it?*
The row runs to two sentences and covers two things. One is what a student with this understanding can do, kept within the confirmed focus. The other is how that shows up in the items of this check.

*Does the meta block say where the standard goes next?*
Yes. The `Leads to` row names the most relevant forward-progression standards, limited to 1–2 of them and identified by code.

*Who holds the copyright, and under what license is the file offered?*
Both Anthropic, PBC and Learning Commons have a copyright notice on the file, each dated 2026. The license is Apache-2.0.